**Q: How do I specify where a click lands in the Claude Messages API browser toolset, and where is the origin for coordinates?**

Click locations use the `BrowserClickTarget` type, which takes one of two forms. A `BrowserCoordinateTarget` names a point in the viewport, and a `BrowserRefTarget` names an element by a reference from a prior `read_page` or `find` result.

The coordinate form has `type: "coordinate"`. Its `x` counts pixels from the left edge of the viewport and its `y` counts pixels from the top edge, which puts the origin at the top-left corner. Both have a minimum of 0, and both use the same frame as a full-viewport screenshot.

```json
{"type": "coordinate", "x": 120, "y": 340}
```

The reference form looks like this:

```json
{"type": "ref", "ref": "ref_7"}
```